**The 90-day AI use policy review**

The 90-day reminder is the calendar entry that Claude Academy's nonprofit tutorial recommends for reviewing an organization's AI use policy on Claude Team or Enterprise. Three situations call for revisiting the policy sooner. One is a change in how Anthropic handles data. Another is a plan to connect a system that holds client or donor data. The third is staff repeatedly asking the policy owner the same question when the policy doesn't answer it.